Adspirer Search Ads, a paid search plugin on the Claude marketplace, is described in its own listing as "an AI performance marketer for search engine marketing (SEM) that works like a member of your team." SEM is the listing's abbreviation for search engine marketing, and the team in question is the user's. The platforms it works on are Google Ads and Microsoft Advertising (Bing Ads).